# ZDR eligibility of the Message Batches API

Zero data retention (ZDR) does not cover the Message Batches API on Claude Platform; the feature's ZDR status is not eligible. The reason lies in how it works. Messages requests in a batch are processed asynchronously, which requires storage, and the data is retained for 29 days.